Picture code inside an agent's environment that tries to post a message to the session using the credential Anthropic issued to that environment. In Claude Managed Agents (beta) with async tools, the attempt fails, and so does one made with a credential limited to one session. The `user.message` event is rejected with a 403 or a 400. Move the send to your application to fix it.